**A teammate deleted a session without archiving it and the volume stuck around. What's the manual cleanup in self-hosted Claude Managed Agents on Kubernetes?**

Verify first, then delete. With the server's port forwarded and `ANTHROPIC_API_KEY` set, ask the server for the session:

```bash
ant --base-url http://127.0.0.1:8400 beta:sessions retrieve --session-id <session-id>
```

Continue only if the answer is `404 Not Found` with `Session not found`. If a session prints, stop, because it isn't deleted.

Next, delete the Kubernetes object that owns the volume:

```bash
kubectl -n cma delete sandboxes -l anthropic.com/session-id=<session-id>
```

That command is for GKE, so substitute `sandboxclaims` for `sandboxes` on other clusters. The session's files go with the object unless the storage class's reclaim policy is `Retain`.